**Timeline of a Tabular Review, from Intake to Spot-Check**

This is the order of work that the tabular-review skill, in the corporate-legal plugin of Anthropic's claude-for-legal repository, sets out for Claude through Step 4.

**Step 0: confirm the inputs.** Claude confirms the documents, the schema and the output. Documents may sit in a VDR MCP (Box, Datasite, iManage), a local folder or a Google Drive folder, or they may be given as a list of files. A set of more than 200 calls for a warning that the job will take a while, along with an offer to start on a materiality-filtered subset.

**Step 1: write the schema.** The column definitions are saved as `.review-schema.yaml` next to the output. This file is the reusable artifact, which the user can edit, extend with a column or re-run against new documents. Claude shows it to the user and waits for confirmation before fanning out.

**Step 2: sample.** Claude tests the schema on 3–5 documents.

**Step 3: fan out.** One sub-agent is assigned to each document, and they work in parallel. Each is told to read the whole document, not a RAG chunk, to find the provision relevant to each column, and to return `{value, state, quote, location}` per column.

**Step 4: normalize.** Among its checks, this pass spot-checks quotes. It re-reads the source at the cited `location` and compares the stored `quote` with it character for character. A mismatch has three results: the cell drops to `needs_review`, the state for calls a human must make; it is noted `quote_mismatch`; and the whole column is flagged for a wider spot-check, because one composed quote suggests other sub-agents in the run may have composed quotes as well.